A developer named Tobias built a status board for his company's Centralized Management rollout. It turns an organization's row green whenever an approval-related event arrives, and yesterday it turned a row green after a mere reminder.

His board reads `parent_organization_centralized_management_organization_updated` activities from the Claude Compliance API (`GET /v1/compliance/activities`). That activity type covers changes to an organization's approval of its parent's setup as well as reminders sent to its administrators, so the type alone does not mean approval. The `action` field says how the approval changed, and it takes one of six values:

- `approval_withdrawn`
- `approved`
- `force_included`
- `joined`
- `reminder_sent`
- `unspecified`

Tobias should branch on `action`, so that `approved`, `approval_withdrawn` and `reminder_sent` lead to different results on the board. His code also needs cases for `force_included`, `joined` and `unspecified`.